Unsetting credentials is not enough if a shell startup file exports them again. Anthropic's orchestration mode example (Claude API, Python SDK, `claude-opus-5-6`) handles both routes when it runs commands for the bash tool locally. Two `-u` options to `env` strip `ANTHROPIC_API_KEY` and `ANTHROPIC_AUTH_TOKEN`, and the `--norc` flag stops bash from reading `~/.bashrc`. Commands otherwise remain unsandboxed, with the launching process's permissions, so this is illustrative code only. The function that builds the argument list below is `run_bash`.

```python
["env", "-u", "ANTHROPIC_API_KEY", "-u", "ANTHROPIC_AUTH_TOKEN", "bash", "--norc", "-c", command]
```